Anthropic's "The founder's playbook: Building an AI-native startup" claims that agentic coding, in which a founder directs AI in plain language to build a codebase, has shortened product development. The timeline from "I have an idea" to "I have a product" is, in its words, "now measured in days, not months." The playbook adds that the founder's role centers on what to build and why, while AI handles the actual construction of real infrastructure ready for real users.